During code review for a trivia game's question generator, a teammate points at the final branch of the routing function and asks, "Does this only run when Claude finished normally?" The game just began requesting questions in a fixed format.

It runs more often than that. A Python `match` on the Claude Messages API's `stop_reason` field whose `case _:` branch returns text accepts `end_turn` and every other unlisted value as a complete answer. With structured outputs or strict tools, one such value is `schema_enforcement_failed`, which models later than Claude 5.5 can return in the rare case that output doesn't match the schema. It needs its own case, which discards the response and runs no tool calls.

```python
def handle_response(response):
    match response.stop_reason:
        case "schema_enforcement_failed":
            return None  # discard; run no tool calls
        # cases for tool_use, max_tokens and the rest go here
        case _:
            return next(
                (block.text for block in response.content if block.type == "text"),
                "",
            )
```